**Q: My team keeps its analytics tables in BigQuery, and I saw there's a plugin for that in the Claude marketplace. I assumed Anthropic built it. Is that right, and what's it meant to do?**

The plugin you saw is probably BigQuery Data Analytics, and its maker is Google LLC, not Anthropic. It appears in the Claude plugin marketplace at claude.com/marketplace/plugins/bigquery-data-analytics. Its listing describes the purpose in one line: "Connect, query, and generate data insights for BigQuery datasets and data." In other words, the listing names three jobs for the plugin: connecting to BigQuery datasets and data, running queries against them, and producing insights from them.